Ambral synthesizes signals from customer activity and interactions into AI-powered models of every account. The system pinpoints who needs attention and why, autonomously drives or recommends expansions, and catches early signs of dissatisfaction to prevent churn. As of Anthropic's November 2025 profile, CTO Jack Stettner was the startup's sole engineer; he relied heavily on Claude Code for development and on the Claude Agent SDK to power the product itself.